**`"oauth": true` and mode `dcr`**

`"oauth": true` makes Claude Desktop on 3P (third-party) register an OAuth client automatically for a remote server in `managedMcpServers`. This is dynamic client registration, mode `dcr`. Writing `{"mode": "dcr"}` means the same thing and accepts no other member. Automatic registration with chosen scopes uses an object that sets any of `scope`, `appendOfflineAccess` and `additionalRedirectReferrerHosts` and nothing else.

```json
{
  "name": "example",
  "transport": "http",
  "url": "https://mcp.example.com/mcp",
  "oauth": true
}
```